**How to test a plugin built with `/plugin-dev:create-plugin`**

`/plugin-dev:create-plugin` is a guided workflow command in Anthropic's plugin-dev plugin, kept in the GitHub repository anthropics/claude-plugins-official, that walks a user through building a Claude Code plugin. Its seventh phase, Testing & Verification, exists to test that the plugin works correctly in Claude Code. Phase 8, Documentation & Next Steps, follows it and makes sure the plugin is well documented and ready for distribution.

1. **Load the plugin.** The workflow has Claude show the user this command for local testing:

   ```bash
   cc --plugin-dir /path/to/plugin-name
   ```

   Copying the plugin to `.claude-plugin/` is the alternative for project testing.

2. **Choose guided or independent testing.** Claude is instructed to ask: "I've prepared the plugin for testing. Would you like me to guide you through testing each component, or do you want to test it yourself?" A user who asks for guidance is taken through every component with specific test cases.

3. **Exercise the skills.** A skill's description contains trigger phrases, the wording that causes it to load. The recommended test is to ask questions that use those phrases.

4. **Run the user-invoked skills.** These are the skills a user calls as slash commands. Run each one as `/plugin-name:skill-name`, and repeat it with various arguments.

5. **Provoke the agents.** Agents handle autonomous tasks, and their definitions include examples of when they should be used. Create scenarios that match those examples and see whether the agent triggers.

The intended output of Phase 7 is a plugin that has been tested and verified working.